**Our nightly Claude jobs on Google Cloud's Agent Platform use batch prediction. Will Enterprise Frontier Safeguards apply to them?**

No. Batch prediction is outside the scope of Enterprise Frontier Safeguards (EFS), a beta offering on Agent Platform, so those nightly jobs won't be covered.

For your other traffic, coverage isn't automatic either. EFS extends only to the endpoints and models that appear in the setup guide, which you get from your Anthropic account team. Compare that list with what your applications call. A request is outside EFS if its endpoint or its model is missing from the guide, even when EFS covers other requests from the same project.